The closing of standalone Claude Design led to two changes in Claude Code 2.1.349, Anthropic's agentic coding tool. Three commands were taken out altogether:

```
/design-login
/design consent
/design revoke
```

A fourth command stayed but with a single destination. Design System artifacts became the only place that `/design-sync` publishes to from that version on.